**Three event-driven Zoom Phone patterns compared**

Among the Zoom Phone scenarios in the partner-built Zoom plugin for Claude (part of Anthropic's knowledge-work-plugins GitHub repository), three patterns that use events are compared here. They differ in which signals they use and what they produce.

| Pattern | Inputs | Result |
|---|---|---|
| SMS follow-up automation | `zoomphonesms://` and Smart Embed SMS events | Follow-up tasks and SLA timers are triggered |
| Call disposition and notes pipeline | `zp-save-log-event` and `zp-notes-save-event` | Custom dispositions are captured and synced to third-party systems |
| Real-time supervisor dashboard | `phone.*` webhooks and call events | Active calls, misses, rejects and queue pressure are tracked |

Smart Embed is the Zoom Phone feature that another of the plugin's scenarios places in a CRM sidebar for making and taking calls. An SLA timer measures time against a service-level agreement, a disposition is a label for a call's outcome, and a webhook is a notification delivered to an application when an event occurs.

The SMS pattern is the only one of the three concerned with text messages, and its purpose is to start further work: a task to complete or a timer to watch. The disposition pipeline moves data instead, taking custom dispositions and sending them on to systems outside Zoom. The dashboard pattern is about observation in real time, and it is the only one of the three that names webhooks as an input. Its four tracked items include queue pressure as well as counts of calls that are active, missed or rejected.